# Code review: a batch cancel script for Claude Platform on AWS

A teammate submitted this command to cancel a Message Batch, a set of requests run through the Claude Message Batches API, on Claude Platform on AWS:

```bash
curl https://api.anthropic.com/v1/messages/batches/$MESSAGE_BATCH_ID/cancel \
    -X POST \
    -H "Authorization: Bearer $ANTHROPIC_API_KEY" > /dev/null
```

**Comment 1: the host and credentials belong to a different platform.** This URL and bearer key are the pattern for the direct Claude API. Claude Platform on AWS uses a regional host and a SigV4-signed request:

```bash
curl https://aws-external-anthropic.$AWS_REGION.api.aws/v1/messages/batches/$MESSAGE_BATCH_ID/cancel \
    -X POST \
    -H 'anthropic-version: 2026-10-21' \
    --aws-sigv4 "aws:amz:$AWS_REGION:aws-external-anthropic" \
    --user "$AWS_ACCESS_KEY_ID:$AWS_SECRET_ACCESS_KEY" \
    -H "x-amz-security-token: $AWS_SESSION_TOKEN" \
    -H "anthropic-workspace-id: $ANTHROPIC_AWS_WORKSPACE_ID"
```

`$AWS_REGION` appears twice, once in the hostname and once in the `--aws-sigv4` value. The access key pair goes to `--user`, the session token goes in `x-amz-security-token`, and the workspace ID goes in `anthropic-workspace-id`.

**Comment 2: the response body is thrown away.** Redirecting to `/dev/null` hides the cause of a failure. The cancel endpoint can answer with `claude_code_key_creator_not_member` or `organization_on_hold`, each with HTTP status 400 and each reported as the value of `error.details.error_code`. Please log the body and keep a fallback branch, because the general HTTP errors of the Claude API can occur too.

**Comment 3: timing.** The pull request asks whether the script must run right after the batch is created. It does not have to. A batch may be canceled at any time before processing ends, so the end of processing is the deadline to plan around.